The names `computer` and `browser` belong to the client toolsets that carry them in a Claude API request. A tool named `computer` alongside `computer_toolset_20260801`, or a tool named `browser` alongside `browser_toolset_20260801`, causes an `invalid_request_error`. So do two entries of the same toolset. Declaring one entry of each is allowed, as in this `tools` array:

```json
[
  { "type": "computer_toolset_20260801" },
  { "type": "browser_toolset_20260801" }
]
```